A change to the Claude Code Agent's AWS infrastructure is checked in three ways and then written up in two. The checks are compiling the TypeScript with `npm run build`, previewing the changes with `cdk diff`, and testing in the dev environment first. The write-up covers documentation of any new resources and outputs, followed by updated cost estimates. This five-step sequence is the contribution workflow for the CDK code in Anthropic's riv2025-long-horizon-coding-agent-demo repository, which is archived and no longer reviews pull requests.